The Ask-Once, Then Route Convention, which the portfolio-rebalance-review skill in Anthropic's Claude for Financial Advisors plugin applies when several connected platforms could supply a household's data, gives the first household search only one follow-up. A match, several candidates, nothing at all or an unreadable error each lead to asking the advisor which platform is the book of record, before any further call to either platform. Multiple candidates go into that same question. A name that fails to resolve does not justify searching the second platform, since the advisor is the one to say where the household is held.